**Strict mode alongside tool search**

Strict mode in the Claude API relies on a grammar that the API builds from a request's tools. On Claude 5.5 and earlier models, the grammar is derived from the full list of tools. As a result, pairing strict mode with `defer_loading`, the field that holds a tool back until tool search discovers it, does not make the API recompile the grammar. This statement is limited to Claude 5.5 and earlier models.